# Code review: a fallback handler that breaks Claude's preserved thinking

This Python harness runs conversations on Claude Fable 5.1 through the Claude API and falls back to an older model that cannot read Fable 5.1's thinking blocks.

```python
def on_fallback(session):
    for m in session.messages:
        if m["role"] == "assistant":
            m["content"] = [b for b in m["content"] if b["type"] != "thinking"]
    session.system += "\nNote: a fallback model answered part of this chat."
```

**Comment 1: the loop deletes reasoning.** Filtering out `thinking` blocks edits the stored history. The prefix check, which verifies that the conversation before a replayed block is unchanged, treats this as a break, named `predecessor_missing` when the removed blocks sat in the middle. Once the conversation returns to Fable 5.1, the reasoning cannot be recovered. The filter is also unnecessary, since the API omits unreadable blocks itself. Delete the loop.

**Comment 2: the banner persists in `system`.** The modified prompt outlives the switch and reaches Fable 5.1 along with blocks created under the old text. The older model's turn reports only the model drop, so the bug looks absent there. It appears as `system_rerendered` on the first Fable 5.1 turn afterward. A tool list re-rendered the same way shows as `tool_set_changed` or `tool_schema_changed`.

**Suggested change:**

```python
def on_fallback(session):
    session.messages.append({
        "role": "system",
        "content": "Note: a fallback model answered part of this chat.",
    })
```

Anything that must change mid-conversation goes in an appended `role: "system"` message, leaving top-level `system` and `tools` alone. Per-model instructions travel the same way and should say that they replace the last model's. This version assumes the fallback model accepts such messages.

**Comment 3: check the caller.** Both models should receive identical `messages`, thinking included, with the beta header and `block_binding` field left in place across the switch.